Lucía codes a booking form for a yoga studio, shown inline in chat. In dark mode her panel stays white, and after she darkens the background the dropdowns and checkboxes still look light.

The messaging reference in the `build-mcp-app` skill of Anthropic's `mcp-server-dev` plugin gives a theming recipe for MCP app widgets using `@modelcontextprotocol/ext-apps`. It toggles a `.dark` class on the document root from the host's `theme` value, both in `onhostcontextchanged` for live changes and once after `connect()`:

```js
const applyTheme = (t) =>
  document.documentElement.classList.toggle("dark", t === "dark");

app.onhostcontextchanged = (ctx) => applyTheme(ctx.theme);
await app.connect();
applyTheme(app.getHostContext()?.theme);
```

On the CSS side, it recommends keeping colors in custom properties with a `:root.dark {}` override block. Setting `color-scheme: light | dark` makes native form controls follow, which addresses her dropdowns and checkboxes.